**Pull request description: first Claude call in our Swift app**

*Summary.* This branch wires in Claude for Foundation Models, the beta Swift package that lets Apple's Foundation Models framework (OS 27 betas) use Claude, and adds a smoke test that prints one answer.

*Change 1: package manifest.* `Package.swift` gains the dependency:

```swift
dependencies: [
  .package(url: "https://github.com/anthropics/ClaudeForFoundationModels.git", from: "0.1.0")
]
```

Colleagues who manage packages in Xcode get the same result from **File** > **Add Package Dependencies…** by entering that repository URL.

*Change 2: target.* Declaring the package is only half of the installation, so `ClaudeForFoundationModels` is now also listed in the app target's dependencies.

*Change 3: smoke test.* The file imports Apple's framework and the package side by side, builds a model for `.sonnet5`, opens a session, awaits one reply and prints its `content`:

```swift
import FoundationModels
import ClaudeForFoundationModels

let model = ClaudeLanguageModel(
  name: .sonnet5,
  auth: .apiKey(ProcessInfo.processInfo.environment["ANTHROPIC_API_KEY"] ?? "")
)

let session = LanguageModelSession(model: model)
let response = try await session.respond(to: "Plan a 4-day trip to Buenos Aires.")
print(response.content)
```

*Why an API key.* Most of the team runs the app in the Simulator, where App Attest, one of the package's ways of authenticating, doesn't work. Developing without App Attest calls for a Developer API key scoped to one workspace, which comes from the Claude Console.

*How to test.*
1. Obtain a Developer API key scoped to a single workspace from the Claude Console.
2. Make it available to the process as the `ANTHROPIC_API_KEY` environment variable.
3. Build with Xcode 27 (beta) and run. An itinerary for Buenos Aires should be printed.

*Out of scope.* Release authentication will come in a later branch.